**Q: I ran `/claude-api build-eval`, got my baseline score, and then it started asking about committing things. Isn't the number all I needed?**

The number answers today's question only. An eval for a Claude app consists of a set of input examples, a way to run the app on each input, and a way to grade each output, and it is useful only if you can run it again. You will want it for the next model, for next quarter's traffic, and after your next prompt rewrite.

That is why `/claude-api build-eval` finishes by making the eval durable. Normally this means committing it to your repo, which is the recommended choice. The workflow also offers a "Don't commit" option for a one-off eval that you don't plan to rerun.